**Telling failures apart when a Claude Tag channel update is rejected**

An HTTP status alone may not identify the problem when changing a Slack channel's Claude Tag settings fails, since four specific codes share status 403 and two share 404. Error handling should also allow for the general Claude API HTTP errors, which any method can return. For the codes specific to the beta Update Slack Channel endpoint, the place to look in the response body is `error.details.error_code`.